**From a long video to a published clip with the OpusClip plugin for Claude**

This walkthrough follows one video through OpusClip, a plugin for Claude that makes short clips from long videos, and names the plugin's tools that relate to each stage.

1. **Provide the footage.** OpusClip works on footage that you supply. Give it a video file or a YouTube URL and submit it for AI clipping. The tools for uploads and projects include `opusclip_create_upload_link`, `opusclip_submit_project`, `opusclip_list_projects` and `opusclip_share_project`.

2. **Read the results.** After clipping, you can read the resulting clips and their transcripts. The reading tools are `opusclip_list_clips`, `opusclip_describe_clip` and `opusclip_get_transcript`.

3. **Refine the edit.** Two tools concern the editing script, `opusclip_get_editing_script` and `opusclip_apply_editing_script`. A third editing tool, `opusclip_create_censor_job`, matches the plugin's ability to censor sensitive moments.

4. **Prepare the social copy.** Social copy is the text that goes with a clip on a social platform. The plugin has a pair of tools for it: `opusclip_create_social_copy_job` and `opusclip_get_social_copy_job`.

5. **Publish or schedule.** Clips go to the social accounts that you have connected. The remaining publishing tools are `opusclip_list_social_accounts`, `opusclip_create_post_task`, `opusclip_schedule_publish` and `opusclip_unschedule_publish`.

Steps 2 and 3 together use six tools for reading and editing clips, and steps 4 and 5 together cover the plugin's six social publishing tools.